Five topics need documenting for each Cowork plugin: its purpose, its list of skills, agents, hooks and MCP servers, the environment variables or configuration it requires, the way each skill is triggered, and, where the plugin ships a `CONNECTORS.md` file, a mention of it. The create-cowork-plugin skill in Anthropic's knowledge-work-plugins repository labels these Overview, Components, Setup, Usage and Customization, and places them in the plugin's README.md.